`isinstance(declared.get("upload"), dict)` is the Python test for whether a call from Claude declares upload support under the experimental `io.modelcontextprotocol/files` MCP extension. Here `declared` is the dictionary of file settings that the call carries in its client capabilities. The test checks the type because the value of `"upload"` is `{}`, and Python evaluates an empty dictionary as false.

```python
# The value of "upload" is {}, which is false in Python, so test its type.
can_upload = isinstance(declared.get("upload"), dict)
```